**What does "This turn stopped because 5 model responses" mean?**

*Got `tool_use_limit_reached_error` in self-hosted Claude Managed Agents, but the agent was nowhere near 500 tool calls.*

That error type has two causes, and yours is unrelated to the 500 count. When the message opens with `This turn stopped because 5 model responses`, the replies ran out of room in the middle of a tool call.

The fix is to ask for the work in smaller pieces. Send a `user.message` to continue the session, and use it to request a smaller portion of the task.

The other cause is the primary thread hitting 500 tool-calling replies in a row without an answer from a client or a worker, the process that runs tools.